Boosting a post, duplicating an ad set or swapping creative on Meta Ads can be requested in a Claude conversation. Other Meta Ads actions available the same way are creating campaigns, ad sets and image or video ads, editing targeting and bids, setting budgets, and pausing or enabling. These come from the Windsor.ai plugin, whose Claude marketplace listing also states that Claude confirms every change with the user and that anything new at the campaign, ad set or ad level begins paused.